Overnight, a newsroom's fact-checking agent works through Managed Agents sessions. An editor notices that checking a birth date gets the same treatment as untangling a disputed budget figure, and asks whether the agent can turn its effort down halfway through a session.

Managed Agents does not offer that. Per-message effort, the beta that changes the effort level mid-conversation through a `role: "system"` message carrying `output_config.effort`, is not available there. What Managed Agents provides instead is a session-level choice: set effort for a session by overriding the agent's model settings. The newsroom can run its simple checks in sessions with a lower level and the disputed claims in sessions with a higher one.

Switching levels between turns is possible in the Messages API, on supported models, with the `mid-conversation-output-config-2026-07-01` beta value.